# How to compare a steps prompt with an outcome prompt in Claude

A steps prompt tells Claude how to do a job, so Claude does it the way you would. An outcome prompt describes the result you want, which lets Claude pick a method you might not have considered. This exercise from Claude Academy's AI Fluency for Scientists (beta) course runs one problem both ways.

**1. Open a new chat for the steps version.** If memory is on, turn it off for this chat only, and do so before sending the first message. Then send the usual method written as instructions:

```
Search for recent review papers on primary cilia formation in human cells. List the genes they mention. Rank the genes by how many papers mention them. Give me the top 15 in a table, with a one-line reason and a citation for each.
```

**2. Open a second new chat for the outcome version.** The separate chat keeps Claude from seeing the first list. Again, if memory is on, switch it off for this chat only before your first message. Then send:

```
I'm planning a focused genetic screen to learn what controls primary cilia formation in human cells. The screen is expensive, so I can only test 15 genes. It will be a success if the genes turn out to matter and at least some of them are new to the field.

Choose the 15 genes however you think best. Give me a table with a one-line reason for each, and tell me how you went about it.
```

**3. Put the two tables side by side.** Count the genes that appear on both. Note what Claude weighed in the second chat that the steps left no room for, and decide which list you would pay to screen.